An auditor reading someone else's test harness for a Claude API project sees the code, config and data, but rarely the circumstances behind them. A shortcut may exist because of a deadline. An odd choice may follow from a constraint or a deliberate trade-off that only the builder knows about. Since that hidden context is almost always present, the job of an eval audit report is to point at items that merit another look, not to pass judgement on the builder.